A grant writer for a museum has asked the staff developer for an agent that digs into a topic in depth. The developer would sooner adapt a ready-made starting point than design from a blank page.

Claude Managed Agents, Anthropic's hosted agent, has quickstart templates, and its onboarding command accepts a template name. For the `deep-researcher` template, the command is:

```
/claude-api managed-agents-onboard deep-researcher
```

Onboarding then proceeds from that template. The word after the subcommand needs to be the name of one of the quickstart templates. A developer who doesn't know a fitting name can run `/claude-api managed-agents-onboard` alone and describe the job in the interview. If one of the templates fits that description, it is offered once before the interview goes on.